**My grading criteria say "confirm each cited URL is live." The agent has unrestricted web access, so the grader can check the links, right?**

It can't. In outcome-driven sessions of Claude Managed Agents (beta, header `managed-agents-2026-04-01`), the grader runs without `web_search` and `web_fetch`. That holds regardless of how the web tool settings are configured: omitting the domain lists, adding hosts to `allowed_domains`, emptying out restrictions in `blocked_domains`, or changing `max_content_tokens` and `user_location` has no effect on the grader. Those settings govern what the agent's own web tools do. A criterion that needs the grader to search for or fetch a page through these tools can't be checked that way, so write criteria that don't depend on it.